A systems administrator, Declan, meant to let Claude Code list directories without asking. He typed `Bash(ls*)` in his allow list and later noticed `lsof` running without a prompt.

One missing character explains it. In a Claude Code Bash permission rule, the space before a trailing `*` is part of the rule. `Bash(ls*)` has no space, so it matches `ls -la` and also `lsof`. `Bash(ls *)` requires a space after `ls`, which keeps `lsof` out while still matching `ls -la`. It matches plain `ls` too, because a trailing `*` preceded by a space covers the bare command when it is the rule's only wildcard. Declan corrects the entry:

```json
{
  "permissions": {
    "allow": [
      "Bash(ls *)"
    ]
  }
}
```